**Why might one organization's Compliance API local sessions include only Cowork and Claude Code, with nothing older than a month?**

That pattern matches an organization with HIPAA readiness enabled. Local sessions are the ones users run on their own machines or in Claude add-ins. With HIPAA readiness on, the Compliance API provides local session data for Cowork and Claude Code only, and that data is stored for 30 days. Local sessions from other Claude products don't come back for such an organization, and transcripts you want beyond 30 days need to be exported in time.

A separate rule can also explain gaps: any session for which zero data retention is in effect is excluded from Compliance API session transcripts.